The gotchas file of grant-rfp-writer, a skill in Anthropic's small-business plugin, names drafting before the go/no-go as "the most expensive failure in the whole skill." The go/no-go is the decision on whether to bid at all. When drafting starts first, an evening, and often several, goes into a response the organization was never eligible to submit, and it comes from a person who has very few evenings to spare. The proposal is then rejected without ever being scored.